When you promote someone to `workspace_admin` or drop them from a Claude Platform workspace in Python, the person comes first in the call. Their `user_` ID is passed positionally, and the `wrkspc_` ID follows as `workspace_id=`. Adding a member uses the reverse arrangement, with the workspace ID in first position. The user-first order applies to two Admin API methods of the Anthropic Python SDK, `update` and `remove` on `client.organization.workspaces.members`:

```python
client = anthropic.Anthropic()
user = "user_01WxYzAbCdEfGhJkMnPqRsTu"
ws = "wrkspc_01JwQvzr7rXLA5AGx3HKfFUJ"

client.organization.workspaces.members.update(
    user, workspace_id=ws, workspace_role="workspace_admin"
)
client.organization.workspaces.members.remove(user, workspace_id=ws)
```